`inference_geo: "us"` on Claude Haiku 5.5 (`claude-haiku-5-5`) restricts model inference to US-based infrastructure and multiplies token prices by 1.1. This model charges higher long-context prices once a prompt goes over 100,000 tokens, and the multiplier is applied to those higher prices too. A cost estimate for a very long Claude API prompt on Claude Haiku 5.5 with US-only inference should therefore start from the long-context rate and multiply it by 1.1.